**Audit finding: unrestricted federation rule for Okta service apps**

*Scope of the audit.* This illustrative finding covers a federation rule used for Workload Identity Federation (WIF) with the Claude API. A federation rule tells Anthropic which identity tokens may be exchanged for a short-lived access token, and its `match` block holds the conditions.

*Observation.* One rule serves three Okta service apps: a nightly report job, an evaluation harness and a support bot. Its `match` block sets `audience` and leaves out `subject_prefix`.

*Risk.* Every service app under a given Okta authorization server carries the same issuer. Without `subject_prefix`, the rule matches all service apps on that server, including ones that do not exist yet. Any team with the ability to register a service app there could obtain a federated Anthropic token.

*Remediation.*

1. Retire the shared rule and create three rules, one for each service app. Reusing a single rule across Okta apps is discouraged.
2. In each new rule, set `subject_prefix` to that app's complete Client ID. Okta writes the Client ID into the `sub` claim for `client_credentials` tokens. The value must not end in `*` when the aim is to pin one app.
3. Keep the `audience` match.

The corrected `match` block for one app looks like this:

```json
"match": {
  "subject_prefix": "0oa1b2c3d4e5f6g7h8i9",
  "audience": "https://api.anthropic.com"
}
```

*Standard applied.* An Okta rule's `match` block should be as narrow as the use case permits. Four controls are available: the exact Client ID, the audience, custom Okta claims, and a separate rule per service app. The audited rule used only the second of these.